**Q: Do I have to opt in to get the 1M context window on Claude Opus 5, and does it cost more than Claude Opus 4.8?**

A: No on both counts. At its July 24, 2026 launch, Claude Opus 5 (`claude-opus-5`) had a 1M token context window as both the default and the maximum. It was priced at $5 / $25 USD per MTok (million tokens), the same as Claude Opus 4.8, and was described as a step-change improvement over that model. It launched with 128k max output tokens and thinking on by default. It was available on the Claude API, Claude in Amazon Bedrock, Claude Platform on AWS, Claude Models on Google Cloud (Google managed), and Claude in Microsoft Foundry.